**Aren't the "tool implementations" and the "agent loop" the same thing?**

*Both terms come up around Claude's computer use tool, and I've been treating them as synonyms.*

They are two separate parts of the environment. Tool implementations are integration code that performs translation: Claude makes an abstract request such as "move mouse" or "take screenshot", and this code carries out the actual operation in the virtual environment.

The agent loop is the program that handles communication between the two sides. It delivers Claude's actions to the environment and brings the results, such as screenshots and command outputs, back to Claude.

Take a `screenshot` call from `computer_toolset_20260801`. The loop hands over the request, the tool implementation captures the display, and the loop returns the image to Claude.